Priya started a refactor from her browser, and now she wants to finish it on her laptop. She runs `claude --teleport` to pull the Claude Code cloud session into her terminal and picks the option to stash her local changes. Earlier that day she had replaced a git-tracked file named `f` with a folder of the same name. Claude Code stops with this message:

```text
Error: Nothing was stashed: "f" is now a folder in place of a tracked file or link, and stashing could delete what's in it for good. Commit the change or move the folder somewhere else, then try again.
```

Claude Code refuses the stash on purpose, because stashing could permanently delete the files inside that folder. Her checkout and git index are left unchanged. The same refusal can follow `/teleport`, and it also applies when the folder replaced a tracked link.